Of the two models that can track their remaining context window through context awareness, one is retired on the platforms that Anthropic operates. A team reaching it through a partner-operated platform should look to that partner for timing, because partners set retirement schedules of their own. The retired model is Claude Sonnet 4.5; the other model with context awareness is Claude Haiku 4.5.